A defendant's first response in a federal civil case, whether an answer or a Rule 12 motion such as a motion to dismiss filed in its place, shares one typical window: about 21 days after service, extending to 60 or 90 days when service is waived. The answer row cites FRCP 12(a) and calls for confirmation by service method, and the motion row cites FRCP 12(b). Both rows belong to the federal table of `IL.md`, the Illinois plausibility-bands file in Anthropic's Claude for Law School Clinics plugin.